Personal keys, service account keys, and Console Admin API keys differ in ownership within a Claude Console organization. The Console Admin API key is the one that belongs to no user and no service account. That gap limits what **Allow API keys to perform sensitive actions** does for it in the Admin API. With the setting on, the key still can't set a workspace's External Storage or human review, can't change OpenTelemetry destinations or the workspaces they cover, and can't send the `data_controls` requests.